**True or false: six statements about Claude for commerce**

Claude for commerce is an open-source reference implementation of a shopping agent for customers and a merchant agent for store operators.

**1. The shopping agent's grounding rules are packaged as a skill.**
False. Grounding, cart and checkout semantics, and presentation are needed on most turns, so they live in the system prompt. The five skills that load on demand are search and discovery, purchase research, planning toward a goal, customer care, and memory and personalization.

**2. The model writes the hosted checkout link into its reply.**
False. Your back end returns the URL and the host renders it, bypassing the model. Checkout stages a summary for the customer to confirm in your app.

**3. The merchant agent's analysis delegate can modify data.**
False. The delegate is optional, its queries are read-only, and it works under a time and size budget. The merchant agent itself explains why a metric moved, which segment was responsible, and pace against a comparable period.

**4. The retail example runs the analysis delegate over a SQL view.**
True. Its merchant portal also has a daily digest, staged restocks, and staged listing fixes. The storefront covers search, comparison, plans, cart, checkout, and memory over the built-in components.

**5. The occupancy calendar belongs to the entertainment example.**
False. It is in the travel portal, next to date-window rate moves, and travel's storefront has date-bound inventory and an itinerary component. Entertainment's portal has event pacing, hold releases that add real capacity, and fee-preserving price moves. Its storefront has timed holds, waitlists, transfers, a venue map, and all-in fee disclosures.

**6. Telecom price moves state the lines affected.**
True. That portal also shows plan mix and protects regulated fees, while the storefront supplies account context, a plan matrix, and server-authored fee disclosures.